**Code review question: a teammate wrote `$client->files->upload(file: $path)` where `$path` is `'/var/data/notes.txt'`. Will the Anthropic PHP SDK read that file from disk?**

No. A plain string given as `file:` is treated as the file's contents, so the Claude Files API would receive the text `/var/data/notes.txt` and none of the notes. The SDK never opens the string as a path. A string is an accepted type for that argument, which makes the mistake easy to miss in review. Ask for the file to be opened and wrapped in a `FileParam`:

```php
use Anthropic\Core\FileParam;

$file = $client->files->upload(
    file: FileParam::fromResource(fopen($path, 'r'), contentType: 'text/plain'),
);
```

The wrapper is required, because a bare `fopen()` handle causes a `TypeError`. `$client->files` works without a beta header on SDK 0.43.0 or later.